**Q: Trying to open the org admin portal in Claude for Government, but I keep landing on my own account page. Bug?**

That redirect is expected if you hold the standard User role. The Claude for Government organization admin portal is reachable by members whose role in the organization is Owner or Primary Owner. Users with the standard User role are sent to their personal account page instead.

Getting in through your organization role means that role has to be Owner or Primary Owner, and roles are changed on the portal's Users page. Tenant administrators are the other group with access: they can open the organization admin portal for any organization in their tenant.